# Briefing: Agent Integration in the Zoom Plugin's Cobrowse SDK Skill

Anthropic's `knowledge-work-plugins` repository on GitHub includes a partner-built Zoom plugin, kept under `partner-built/zoom-plugin`. Its README describes it as "A Claude plugin for planning, building, and debugging Zoom integrations." The plugin helps choose the right Zoom surface, shape implementations, debug failures, and route into the right Zoom references without making the user read the whole doc tree first.

One of the plugin's skills, `cobrowse-sdk`, covers the Zoom Cobrowse SDK. Among its examples is a short note titled "Agent Integration", stored at `skills/cobrowse-sdk/examples/agent-integration.md` within the plugin directory.

## What the note says

The note defines the integration in a single sentence: "Agent integration joins an active customer session by PIN using an agent-role token." That sentence contains three elements:

- **The target.** The agent side enters a customer session, and that session is an active one.
- **The means of joining.** The session is joined by PIN.
- **The credential.** The token used for the join carries the agent role.

A developer building the agent side of a Zoom Cobrowse SDK integration therefore works with two items, according to the skill: the PIN and the agent-role token.

## Where the note points next

The note contains no code. It closes with two references for further reading, one labelled "Get Started" and one labelled "Authorization (official)".